incident-communications is the skill in the Rootly plugin for Claude that drafts incident updates. Working from Rootly incident evidence, it writes responder updates, executive updates, customer updates, or incident commander handoff updates. Its intended uses are stakeholder briefs and status-update drafts. Two slash commands in the plugin, /announce and /brief, serve as aliases for this skill.